One-change-per-round governs ordinary rounds of `/claude-api hillclimb`, where a Claude-powered app is altered and re-scored against a fixed eval. The breadth pass, which applies minimal coverage for many uncovered dimensions at once, breaks the rule on purpose. Its dimensions are independent, its question is coverage rather than attribution, and no single addition would move the score enough to measure. One such round covers more ground than the serial loop does in ten.